**Before my cleanup script removes a Claude Managed Agents session, I'd like it to fetch the session's details. Are those two separate endpoints?**

They share one URL, `https://api.anthropic.com/v1/sessions/$SESSION_ID`, and the HTTP method picks the operation. `GET` returns the session's details, while `DELETE` deletes the session. Neither sends a request body, and both use the common Managed Agents headers, beta header included:

```bash
HEADERS=(
  -H "Content-Type: application/json"
  -H "x-api-key: $ANTHROPIC_API_KEY"
  -H "anthropic-version: 2026-10-21"
  -H "anthropic-beta: managed-agents-2026-04-01"
)

# Details
curl https://api.anthropic.com/v1/sessions/$SESSION_ID "${HEADERS[@]}"

# Delete
curl -X DELETE https://api.anthropic.com/v1/sessions/$SESSION_ID "${HEADERS[@]}"
```

In your script, run the `GET` first, then repeat the same URL with `-X DELETE`.